**`btgt_`: the Bundle target ID**

`btgt_` starts the `id` of a Bundle target in the Claude Tag API, a beta for Claude Enterprise organizations, and that `id` fills `{target_id}` in paths. Even a valid one returns `404` under any of these conditions:

- The target belongs to another Bundle.
- The target was detached.
- The channel or workspace it names isn't set up in Claude Tag anymore.

The third case can arise even though nobody detached the target.